Status 404 has a separate meaning on each write endpoint for Claude Enterprise group membership in the Admin API. From `POST /v1/organizations/rbac_groups/{rbac_group_id}/members`, it reports that the `user_id` is not a member of any of the enterprise's organizations. From `DELETE /v1/organizations/rbac_groups/{rbac_group_id}/members/{user_id}`, it reports that the user is not a member of that group. The add checks organization membership, while the removal checks group membership.